**I just connected my Cloverleaf account to Claude and I'm staring at an empty chat box. What sort of thing am I supposed to ask?**

Ask about the people you work with. Cloverleaf's listing in the Claude marketplace gives three sample prompts: "How do I work best with Dana?", "Help me prep for my 1:1 with my manager," and "How should I give this feedback?" According to Cloverleaf, Claude handles such a question by looking up the relevant colleagues in your organization and pulling the insights that come from their personality and strengths assessments. It then replies with specific, behavior-based guidance, which Cloverleaf contrasts with generic advice.